An engineer at a warehouse-software company writes AI agents in Go on Microsoft's agent library. Her agent can call tools that move stock records, and she wants a security check around each tool that it is able to reach.

The Arcjet plugin in the Claude marketplace includes a skill for her stack, `integrate-arcjet-guard-agent-framework-go`. The listing says it integrates Arcjet Guard into Microsoft Agent Framework for Go, found at github.com/microsoft/agent-framework-go. Arcjet Guard is the Arcjet protection applied to code such as AI agent tool calls. The skill's method is to wrap a `functool` or an MCP (Model Context Protocol) tool with `GuardTool`, and it covers guarding every tool an agent can see. She installs the plugin through the listing's "Add to Claude" link and uses this skill for the integration.